**Q: I've finished with the NVIDIA OpenShell quickstart for Claude Managed Agents. Once I delete the sandboxes, everything is gone, yes?**

No, several things remain. Cleanup starts with stopping every `start.sh` (the script that runs the poller) with Ctrl-C, and deleting the sandboxes comes after that. Still in place, for you to keep or remove, are the agent and the environment, which you can archive in the Console, the session, and the `shs-openshell` image. Docker removes the image:

```sh
docker rmi shs-openshell
```

The environment key, which you minted in the Console and pasted into `.env` as `ANTHROPIC_ENVIRONMENT_KEY`, should also be revoked in the Console when you are done with it.